**Our Claude Sonnet 5.5 job wakes up every 45 minutes, does one turn, and sleeps. I've always refreshed the 5-minute cache in between because I thought refreshes were nearly free. Am I wrong?**

For that schedule, yes. Keep-alive requests, the extra calls that refresh the 5-minute prompt cache, lose ground to the 1-hour cache as the wait before every turn grows. Anthropic re-billed each keep-alive session's own tokens from its triage benchmark at 1-hour cache prices, and on Claude Sonnet 5.5 keep-alive cost 66% to 73% more with 45-minute pauses before every turn. The penalty was smaller at shorter waits: 9% to 10% more at 20 minutes and 7% more at 6 minutes. The 6-minute figure excludes one run in which two keep-alive requests timed out. The 1-hour duration suits your job better.